**Keeping tool search while other pre-release betas are off**

An organization may want Claude Code to drop pre-release capabilities with `CLAUDE_CODE_DISABLE_EXPERIMENTAL_BETAS=1` yet avoid loading every MCP tool upfront. This works for `ANTHROPIC_BASE_URL` gateways and for direct connections that lack the HIPAA configuration: the tool-search beta header, the `defer_loading` fields and the `tool_reference` blocks continue to go out. It doesn't work on cloud providers or for sign-ins through a Claude apps gateway, and sessions with the HIPAA configuration keep tool search off regardless. The means is an override in managed settings, supported from v2.1.227.